**`removal_callers` and `OnlyNamedRolesMayRemove`**

`removal_callers` holds the ARNs named as removal callers for the transcripts role or the review role in the Amazon S3 Terraform file for Enterprise Frontier Safeguards (EFS). A Deny statement in each role's trust policy checks it:

```hcl
{
  Sid       = "OnlyNamedRolesMayRemove"
  Effect    = "Deny"
  Principal = { AWS = "*" }
  Action    = "sts:AssumeRole"
  Condition = {
    ArnNotEquals = {
      "aws:PrincipalArn" = each.value.removal_callers
    }
    StringEquals = {
      "sts:SourceIdentity" = each.value.removal_identity
    }
  }
},
```

Any principal outside that set is refused when it tries to assume the role with the removal source identity. The published file is review-only; the customer runs the one from the **Connect storage** dialog box.